An iOS app built on the Zoom Video SDK has to know where to fetch its token, and that address is taken from the developer's own backend configuration. The partner-built Zoom plugin for Claude (in Anthropic's knowledge-work-plugins repository) covers this in its Video SDK iOS reference, giving "Your backend config" as the place to find the value. The variable that holds this token fetch endpoint is a required one, `VIDEO_SDK_TOKEN_ENDPOINT`.